**Lab exercise: remember a request, then compact it (Python SDK)**

*Goal.* Practise keep-tail compaction on the Claude API with Claude Opus 5.6. This beta technique summarizes the earlier messages and keeps the later ones word for word behind the returned compaction block.

*Background.* If your program sends thinking blocks back on a model with preserved thinking, one of the conditions for kept thinking limits where you may divide the history. Dividing between a reply and the next `user` message is acceptable. Dividing where a previous request ended is acceptable too, and this lab uses that option.

*Step 1.* Copy the messages of an ordinary request, and keep appending to `history` afterwards.

*Step 2.* Compact exactly that copy. The tail is whatever the history has gained since.

```python
import anthropic

client = anthropic.Anthropic()
history = [{"role": "user", "content": "Outline a bike repair course."}]

sent = list(history)
response = client.beta.messages.create(
    model="claude-opus-5-6",
    max_tokens=8192,
    betas=["compact-2026-09-04"],
    messages=sent,
)
history.append({"role": "assistant", "content": response.content})

tail = history[len(sent):]
summary = client.beta.messages.create(
    model="claude-opus-5-6",
    max_tokens=16000,
    betas=["compact-2026-09-04"],
    messages=sent,
    compaction={"type": "summarize"},
)
if summary.stop_reason == "compaction":
    history = [{"role": "assistant", "content": summary.content}, *tail]
```

*Check your work.* The compaction call must receive `sent` with nothing added and nothing removed. The tail goes back unmodified, with its thinking blocks included. This cut satisfies the condition on position only; the remaining conditions for kept thinking must hold as well.

*Porting note.* `compact-2026-09-04` is the required beta on the Messages API. On Amazon Bedrock (bedrock-runtime) the feature is reached through the InvokeModel API, and there the beta travels in the request body.